**I'm new to this. If I ask the Email Marketing for GoHighLevel plugin to write an announcement, what do I actually get, and does it save anything before I've looked at it?**

The skill for this is write-email-campaign, part of the MakeBox plugin Email Marketing for GoHighLevel in the Claude marketplace. It writes a newsletter, an announcement or an offer email, and it produces subject lines, preview text and the body. You are then shown the email as it looks in the inbox. The save comes after your approval: at that point the skill stores the email in GoHighLevel as a draft campaign.